**Q: Train up, test flat. Peek at the test transcripts to see why? (Claude app, hill-climbing.)**

Don't open them. The test split is the set of eval cases held out from iteration, and it is the only thing separating a real improvement from an overfit one, meaning a gain tuned to the cases you read. The division of labor is strict: the analyzer reads train transcripts, and the headline score comes from test. Opening test transcripts, or letting the content of test cases shape a proposed change, breaks that wall and takes the result's credibility with it. Keep diagnosing from train failures, and report the gap between train and test as it stands.